**Q: If an incoming Zoom webhook fails signature verification, I assume the Zoom plugin's fallback design queues it and tries again later, like other failures?**

No, it rejects the request. In the Zoom plugin's reference "Distributed Meeting Creation and Event Processing with Fallbacks" (GitHub repository anthropics/knowledge-work-plugins), the fallback matrix lists a primary response and a fallback for each kind of failure. For a webhook verification failure, the primary response is to reject with `401`, and the fallback is to alert the security pipeline. The reference topology places signature verification and URL validation at webhook ingress, ahead of the queue. Buffering in the queue is the primary response to a different failure, the webhook processor being down.